The optional `id` string in `organizationAnnouncement` controls when people who closed an announcement in Claude Desktop on 3P (key available since 5.1231.0) see it again. With an `id` set, the message returns only when that `id` changes. Without one, any change to `title` or `body` brings the message back.

```json
{
  "organizationAnnouncement": {
    "title": "Office hours",
    "body": "Bring your questions on Tuesdays.",
    "id": "office-hours-1"
  }
}
```